A tech lead covering for an absent product manager has to send the developers their regular status note and does not know what to put in it. The stakeholder-update skill in Anthropic's Product Management plugin offers an engineering template with five parts:

```
Shipped:
- [Feature/fix] — [Link to PR/ticket]. [Impact if notable].

In progress:
- [Item] — [Owner]. [Expected completion]. [Blockers if any].

Decisions:
- [Decision made]: [Rationale]. [Link to ADR if exists].
- [Decision needed]: [Context]. [Options]. [Recommendation].

Priority changes:
- [What changed and why]

Coming up:
- [Next items] — [Context on why these are next]
```

The shape follows what the skill says engineers want: clear priorities, technical context, blockers resolved and decisions that affect their work. Shipped items link to PRs or tickets, and in-progress items name an owner, expected completion and any blockers. Decisions already made carry a rationale and an ADR link if one exists, while decisions still needed carry context, options and a recommendation.